Priyanka maintains a static site and asks Claude Code to replace a generated configuration file completely. On her machine the file is overwritten straight away. Her colleague, who uses an older model, still sees the file being read before it is replaced. She wonders why the two sessions differ.

Claude Code 2.1.228 changed a rule of the Write tool. Newer models can now overwrite an existing file that they haven't read in the current session, which matches the Edit tool's rules. Older models still require the read first.

The outcome therefore depends on the model as well as on the Claude Code version, and two people on 2.1.228 can see different behavior. The Claude Code changelog entry for 2.1.228 describes the two groups only as "newer models" and "older models", without listing model versions.